Each new class added to a support ticket classifier brings a need for more examples, so a Claude prompt that worked for a short intent list can become awkward to manage at 20+ categories. One way out is to stop asking a single prompt to do everything. Group the intents into a taxonomic tree, put classifiers at each level, and let tickets cascade down through them. This design is called a hierarchical classification system, built from a mixture of classifiers.